The Financial Analyst subagent does the middle part of the expected flow of the Chief of Staff Agent in Anthropic's claude-cookbooks repository. It executes the Python script `hiring_impact.py`, receives the analysis results, generates a report and returns its findings to the Task tool. The Task tool then hands the subagent results to the Chief of Staff. In the Mermaid sequence diagram, where `FA` stands for the Financial Analyst, these steps are:

```
FA->>Scripts: Execute hiring_impact.py
Scripts-->>FA: Return analysis results
FA->>FA: Generate report
FA-->>Task: Return findings
Task-->>Chief: Subagent results
```